**`thread.send()` and `thread.toolRunner()`**

`thread.send()` adds a turn to a message thread, the beta object in the Anthropic TypeScript SDK that keeps a conversation on the server. Create the thread once with `client.beta.messages.thread()`, giving it params such as `model`, `max_tokens` and `system`, then await `send()` with each new user message. `thread.toolRunner()` runs the tool loop over the same thread.

```ts
const thread = client.beta.messages.thread({
  model: 'claude-sonnet-5-6',
  max_tokens: 1024,
  system: 'You are a support agent for Acme.',
});

const first = await thread.send({ role: 'user', content: "My order #4821 hasn't arrived." });
const second = await thread.send({ role: 'user', content: "It's been two weeks." });
```